**`LSP server "<name>" is not used for <ext> files`**

This warning appears on the **Errors** tab of `/plugin` in Claude Code when two enabled LSP (language) servers claim the same file extension. Claude Code assigns one server per extension. The server that registered first handles those files, and the server named in the warning isn't used for them. The rule is the same whether both servers come from a single plugin or from two different plugins.